Before Claude can summarize a week of company news, it has to be able to read the places where that news lives. Access to the user's workspaces is therefore the required context for a company newsletter. To grant it, the user opens Settings > Connectors in Claude, locates the connector for Slack along with the integrations for Gmail and Google Drive, and enables each of them.